**Troubleshooting the Claude API's Update User endpoint**

These checks apply when a call to `POST /v1/organizations/users/{user_id}`, the endpoint that updates a member's organization role, does not succeed.

**The response has HTTP status 403.** Read `error.details.error_code` in the response body. The Update User endpoint has one error code of its own, `sandbox_egress_restricted`, which comes with status 403. The endpoint can also return the Claude API's general HTTP errors, as any method can, so inspect that field to confirm whether `sandbox_egress_restricted` is the error at hand.

**A change to `managed` does not go through.** The `managed` role belongs to Claude Enterprise organizations, which accept just two values, `user` and `managed`. Confirm the organization type first. Then confirm the scopes, meaning the named permissions behind the request: setting `managed` calls for both `write:members` and `write:rbac_groups`.

**A change to `admin` does not go through.** The API cannot assign `admin`. A Console or API organization accepts `user`, `developer`, `billing` and `claude_code_user` through this endpoint, so the request has to use one of those four.

**A change to `developer`, `billing` or `claude_code_user` does not go through.** Those three values are accepted by Console and API organizations, and they are missing from the Claude Enterprise list.

**The request has no `anthropic-version` header.** That header is an optional string for Update User, so the endpoint does not require it. A request that includes it can be written with `-H 'anthropic-version: 2026-10-21'`.